# Questions from a child organization admin after enrollment

When a company enrolls in Claude's centralized management, in beta on Enterprise plans, company-wide settings move to the parent organization's console at admin.claude.com. These answers are for admins of a child organization, one of the individual Claude organizations under that parent.

**Do I still control session duration and the IP allowlist?**
Yes. Session duration remains with each child organization for the duration of the beta, and your organization keeps its own IP allowlist.

**Where are the API keys scoped to my organization?**
They stay in your organization's admin settings and don't appear on the parent's API keys page. You can still create keys of that kind, but not keys that work across every organization.

**Can I start a domain claim?**
No. A domain claim, which migrates personal accounts on the company's domains into an organization, is now started by parent owners and admins from the parent console rather than from a child organization's settings. They choose one child organization for the accounts to migrate to.

**Which accounts does a claim include?**
It covers all Free, Pro, Max, and Ultra accounts on the domains that are verified at that point.

**My organization was chosen as the destination. What do those people need?**
A seat in your organization is required for anyone who wants to bring their data. Each person chooses between Bring what you can and Start fresh. Whichever they select, their personal account closes, and not everything can move.